When an auto-backgrounded MCP tool call completes, a host built on the Claude Agent SDK for TypeScript can learn from the `task_notification` which files the call returned by reference. Release 0.3.257 introduced this listing. Matching `tool_use_id` tells the host which tool call the notification belongs to. The files are listed in a field named `resource_links`, which is optional and may be absent from a notification.